**Does it matter where I put the asterisk in a Claude Code Bash allow rule? I figured `git *` and `git log *` were about the same thing.**

They're very different. Claude Code matches everything before the first `*` as written, so those leading words are what restrict the rule. In `git log --oneline main`, `git` is the program and `log` is the subcommand, the word that decides what the program does. `Bash(git log *)` permits only `git log` commands, whereas `Bash(git *)` permits every git command.

Put the `*` after the subcommand. If an allow rule has a `*` ahead of the subcommand, as `Bash(git * main)` does, Claude Code warns you about it at startup.